An IT administrator at a freight company wants Claude to be as well equipped in a Slack channel shared with a carrier as it is internally. He picks the most generous option he can find, then sees that Claude replies but ignores the workspace's instructions and can't reach the workspace's repositories.

Nothing is misconfigured. A channel shared with another company is a Slack Connect channel, and Claude Tag's access there is capped at channel-only access. Setting **How should Claude work in channels with guests** to **Full access** lets Claude answer, but gives it exactly the same limited access in that channel as **Channel only**. Under either value, Claude follows the channel's own instructions and receives no connections, repositories or instructions inherited from the workspace or from the **Slack** page in the admin settings. No value of this setting lifts the cap.